The 2025 Claude 4 Invite Sweepstakes from Anthropic awarded entries per successful referral. A referral counted when a unique person signed up for a first-time Claude.ai account through the user's referral link and then sent at least one message to Claude. Each such person gave the referring user an entry in the sweepstakes pool, with a cap of 100 entries per user.